Luis is laying out a table that shows each revision of a customer-support skill, and he needs to know which columns he can fill before writing any front-end code.

He can take them from List Skill Versions, the Claude API beta endpoint `GET /v1/skills/{skill_id}/versions`. In the example 200 response, each item in the `data` array looks like this:

```json
{
  "id": "id",
  "created_at": "2024-10-30T23:58:27.427722Z",
  "description": "description",
  "name": "name",
  "skill_id": "skill_01JAbcdefghijklmnopqrstuvw",
  "type": "skill_version"
}
```

That gives six fields. `name` and `description` make readable columns, `created_at` is a timestamp he can display as the creation date, and `id` sits beside `skill_id`, which carries the skill's identifier. The `type` field holds the value "skill_version" in this example.